**Q: Checklist for rolling out a tool change to an agent in Claude Managed Agents?**

For Claude Managed Agents (beta):

1. Send the complete list. An agent update replaces the entire `tools` array (`Tools` in the C# and Go SDKs), so include every entry you intend to keep.
2. Expect only new sessions to pick it up. Existing sessions are untouched by an agent update.
3. Repoint deployments. Each deployment pins an agent version and has to be pointed at the new one.
4. Update agents that reference this one. If another agent names it in the `predefined_agents` list of its `subagents` or `workflows`, that agent keeps the version it pinned until you update it as well. The list is `predefinedAgents` in Java and PHP, and `PredefinedAgents` in C# and Go.